A seventh-grade teacher tends to lecture so long that the bell rings before students touch a document. The `k12-lesson-plan-creation` skill for Claude for Teachers constrains a social studies lesson sequence in ways that address this.

Phases run in teaching order: background knowledge, source work, discussion, exit ticket. Their minutes must sum exactly to the period. The background phase carries its content inline as short labeled chunks that the teacher actually says, a half page at most and never an essay. Source work uses 2–3 guided analysis questions on a scaffold. Students first observe, then source or contextualize, and finally corroborate and connect to the supporting question, which is the narrower question this single lesson investigates within the unit.